Aisha made a pie chart of Claude skill usage per team, and the slices add up to more than the company-wide figure. Nothing is broken. She called the Claude API's beta Get Skill Usage endpoint (Claude Enterprise plan, `read:analytics` scope) grouped by RBAC (role-based access control) group:

```
GET /v1/organizations/analytics/skills?date=2026-02-11&group_by[]=rbac_group_id
```

Grouping by `rbac_group_id` attributes a user to every group they held at any point during each covered UTC day. A person who belongs to two groups, or who switched groups during the day, counts toward both. The grouped rows are therefore not an exclusive partition and can sum above org-level totals. Aisha should read each group's rows on their own and take the organization total from a request without `group_by[]`, not from adding the groups together.